Readable resources on a Model Context Protocol (MCP) server can change in two ways: a single resource is updated, or the list of resources changes. Protocol version 2026-07-28 gives each case an optional boolean. Support for subscribing to updates of one resource is `subscribe`, and support for list change notifications is `listChanged`. Both live inside the `resources` field of `ServerCapabilities`, which a server includes whenever it has any resources to read. With neither flag, the minimum form is:

```json
{ "resources": {} }
```